**Our company uses Claude Desktop through a third-party provider. My understanding is we can get slide decks and designs from Claude there as long as the app is recent enough. Correct?**

Correct, and the minimum is Claude Desktop version 4.16336.0. Organizations that run that version or a later one through a third-party provider can now ask Claude for a design or a slide deck and then edit what it produces. The capability is in beta. If your organization's Claude Desktop installation is older than 4.16336.0, it falls outside the stated requirement, so check the version number first.